Some entries next to your Claude chats may look like conversations but won't follow you into a Team or Enterprise workspace. If you're on Pro, Max, or Ultra and began a Cowork task on or after October 6, 2026, it runs in the cloud even in Claude Desktop, and migration leaves cloud Cowork tasks behind, scheduled ones too. They are deleted along with the closed personal account, so save their files and outputs before you migrate.